What happens when your back end copies a customer-paid Messages API request straight into a message batch? The Claude API refuses that request, and neither your organization nor the customer's Claude organization is billed for it. Charging a linked customer is the job of Linked billing, in beta under Claude Platform OAuth, and batches are outside what it can bill. You can recognize the refusal in the request's result, which is `errored` with an `invalid_request_error`. Batched requests should instead have `bill_to` set to `self` or no `billing_policy`.